The MCP Governance Working Group drafts, revises, and maintains the text of the Model Context Protocol project's Code of Conduct, together with the adjacent documentation on reporting and escalation. It cannot change the content alone. A content revision first needs consensus in the Working Group and then approval from the Core Maintainers. Decisions on individual incident reports are outside the group's purview.